The `/v1/compliance/activities` endpoint serves the Activity Feed of Anthropic's Compliance API, and window polling calls it with a GET bounded by creation time. This cURL request authenticates with a Compliance Access Key in `x-api-key`, sets `anthropic-version` to `2026-10-21`, and asks for one hour of activity at the maximum page size of 5,000.

```bash
curl --fail-with-body -sS -G \
  "https://api.anthropic.com/v1/compliance/activities" \
  -H "x-api-key: $ANTHROPIC_COMPLIANCE_ACCESS_KEY" \
  -H "anthropic-version: 2026-10-21" \
  --data-urlencode "created_at.gte=2026-04-20T07:00:00Z" \
  --data-urlencode "created_at.lt=2026-04-20T08:00:00Z" \
  --data-urlencode "limit=5000"
```